`src/internal/qs` is a directory in the anthropics/anthropic-sdk-typescript GitHub repository that holds a vendored version of neoqs, meaning a copy of that library kept inside the repository. The neoqs project (https://github.com/PuruVJ/neoqs) is a TypeScript rewrite of qs (https://github.com/ljharb/qs), a query string library. Because the directory sits under `src/internal`, its code is not part of the package's public API and will change between releases.